**Q: We're using the full-page Zoom meeting UI on our site, and I'd love to hide a couple of buttons and open in gallery layout. Which settings control that?**

A: In Client View, the full-page option of the Zoom Meeting SDK for Web, these are options of `ZoomMtg.init()`. The Zoom plugin's zoom-meeting-sdk-web skill lists five display options:

- `showMeetingHeader` shows the meeting number and topic (default true).
- `disableInvite` hides the invite button (default false).
- `disableRecord` hides the record button (default false).
- `disableJoinAudio` hides the join audio option (default false).
- `disablePreview` skips the A/V preview (default false).

A separate option, `defaultView`, accepts `'gallery'`, `'speaker'` or `'multiSpeaker'`.

```javascript
ZoomMtg.init({
  leaveUrl: 'https://yoursite.com/meeting-ended',
  disableInvite: true,
  disableRecord: true,
  defaultView: 'gallery',
});
```